# Which MCP server config type to use in the TypeScript Agent SDK

The TypeScript Agent SDK describes Model Context Protocol (MCP) servers with `McpServerConfig`, a union of four types. What you have in hand for the server decides which one fits.

| You have | Config type | `type` value | Required fields |
| :- | :- | :- | :- |
| A command | `McpStdioServerConfig` | `"stdio"` (optional) | `command` |
| A URL for an SSE server | `McpSSEServerConfig` | `"sse"` | `type`, `url` |
| A URL for an HTTP server | `McpHttpServerConfig` | `"http"` | `type`, `url` |
| An in-process server | `McpSdkServerConfigWithInstance` | `"sdk"` | `type`, `name`, `instance` |

**Choose stdio for a server given as a command.** Only the `command` string is mandatory. You may add `args` (a string array), `env` (`Record<string, string>`), `timeout` (a number) and `alwaysLoad` (a boolean), and even `type: "stdio"` can be left off.

**Choose SSE or HTTP for a server given as a URL.** The two types have the same fields and differ only in `type`, which must be stated. Both accept optional `headers` (`Record<string, string>`), `timeout` (a number) and `alwaysLoad` (a boolean).

**Choose the SDK type for a server that runs in your own process.** This config is what `createSdkMcpServer()` returns: `type: "sdk"`, a `name`, an `instance` (an `McpServer`) and an optional `timeout`. You can add one more optional field yourself, a `tools` list of `McpServerToolPolicy` entries, each of which names one of the server's tools and sets the permission policy for calls to it. That list requires Agent SDK v0.3.301 or later and Claude Code v2.1.301 or later; an older Claude Code executable ignores it.